**Q: I'm new to the Claude Agent SDK and writing a session store. What is the `key` object passed to my methods?**

It is a `SessionKey`, and it addresses exactly one transcript in your `SessionStore` (the adapter that mirrors transcripts to your backend). Its TypeScript shape is:

```typescript
type SessionKey = {
  projectKey: string;
  sessionId: string;
  subpath?: string;
};
```

`projectKey` is a stable, filesystem-safe encoding of the working directory. `sessionId` is the session's UUID. `subpath` is optional and is set when the entry belongs to a subagent transcript or a sidecar file rather than the main conversation. In Python, `SessionKey` is a `TypedDict` with `project_key`, `session_id`, and a not-required `subpath`. One session can therefore have several keys that differ only in `subpath`.